**The final quiz in AI Fluency for Builders**

AI Fluency for Builders is a course on Claude Academy, and its last step is a course quiz. The quiz is short. It contains 8 questions, and Claude Academy lists it as taking 6 minutes.

The questions revisit material from the course. They fall into three areas:

1. **The 4D Framework and the builder's toolkit.** These are two named subjects of AI Fluency for Builders that the quiz returns to.
2. **Writing product requirements and acceptance tests with AI.** Product requirements describe what a product should do, and acceptance tests check whether the finished work meets those requirements. The quiz covers producing both with the help of AI.
3. **Evaluating what AI produces.** This area concerns how a builder judges the output that comes back from AI.

A learner who is preparing for the end of AI Fluency for Builders can use these three areas as a review list. The listed time of 6 minutes, spread over 8 questions, averages out to 45 seconds per question, which makes the quiz a brief closing check on the course material.